A well-written `deny_reason` names the change that the blocked user should make. The AI security server in Inference hooks, a Claude Enterprise-only feature, returns this text, and the end user sees it when a request is denied. "Remove the pasted access key from your message and try again" identifies the kind of content to take out. A scanner code such as "R-208" should be avoided, because only the team that built the scanner can interpret it. The text is truncated at 500 characters.